Nightly regression tests for a gym's coaching app keep eating the reserved capacity meant for members, even though the test code never asks for special treatment. The company holds a Priority Tier commitment for Claude Sonnet 4.6, which is capacity that the Claude API prioritizes over other requests.

With a commitment in place, Messages API requests use Priority Tier by default, which explains the drain. Setting `service_tier` to `"standard_only"` keeps a request on standard capacity alone. In the test suite, using the Python SDK:

```python
client = anthropic.Anthropic()

message = client.messages.create(
    model="claude-sonnet-4-6",
    max_tokens=1024,
    messages=[{"role": "user", "content": "Plan a 20-minute leg workout."}],
    service_tier="standard_only",
)
print(message.usage.service_tier)
```

Member-facing calls can omit the parameter and keep the default, `"auto"`. The choice matters only to organizations with an existing commitment: service tiers are legacy, and new commitments can no longer be bought.